# Design note: showing readers where a Claude API answer came from in a PDF

**Goal.** A Python application answers questions about a PDF through the Claude API and shows the supporting passage inside the document.

**Request shape.** Citations work on all current Claude models, and this design uses `claude-sonnet-5-5` as `MODEL`. They are switched on in the document block, which precedes the question in the user message. Here `pdf_data` is the base64-encoded file and `question` is the user's text:

```python
response = client.messages.create(
    model=MODEL,
    max_tokens=2048,
    messages=[{"role": "user", "content": [
        {
            "type": "document",
            "source": {"type": "base64", "media_type": "application/pdf", "data": pdf_data},
            "title": "Amazon 2023 Shareholder Letter",
            "citations": {"enabled": True},
        },
        {"type": "text", "text": question},
    ]}],
)
```

**Constraint.** The location in a PDF citation is limited to page numbers. Finding the spot on the page is the application's job. The Claude Cookbook's Citations notebook does it with the third-party library PyMuPDF (`import fitz`), matching quoted text against page contents and writing a new annotated PDF.

**Decision: search for `cited_text`, not for the answer text.** Each citation's `cited_text` holds the document's own wording, while the text block around it holds Claude's wording. The notebook's example on Amazon's 2023 shareholder letter, in which the notebook's model is `claude-sonnet-5-5`, shows the difference. Claude presented North America, International and AWS revenue as a bullet list, and the citation quoted the letter's single sentence beginning "By segment". The quoted sentence is the string that exists in the PDF, so it is the one to match.

**Decision: treat a miss as a possible outcome.** PyMuPDF's `page.search_for` can return no matches for the cited text on a page. Following the notebook, the application tests `if text_instances:` on the search result, highlights only when matches exist, and otherwise reports that the text was "not found on page" with the page number.